"Where do I find the identifier to paste in here?" asks a new hire at a music-notation software company. He is setting up a weekly research run and has stopped at the two lines that say which agent to use and where it runs.

For the Field monitor quickstart in Claude Managed Agents, there is nothing to look up. Its deployment file, `deployment-weekly-field-digest.yaml`, gives both values as relative file paths:

```yaml
name: Weekly field digest
agent: "./agent.md"
environment_id: "./environment.yaml"
```

The `agent` key points at the Markdown file that defines the Field monitor agent. The second key is the one that misled him: although it is named `environment_id`, its value in this template is the path `./environment.yaml`, not an ID. He leaves both quoted paths as written and makes sure they match the locations of his files.